**Q: This is driving me a bit mad. Every time I connect to my SSH host from Claude Desktop on Windows, I get two push approvals instead of one. Is something misconfigured?**

**A:** It's expected in third-party (3P) deployments. Claude Desktop v4.16336.0 (2026-11-03) changed SSH from Windows over OpenSSH so that each connection signs in at least twice and keeps those sign-ins open. A one-time code or push is asked at each sign-in, which explains your two prompts. Host administrators should also check any per-user login limit, because it must leave room for these open sign-ins. The sign-in dialog offers a Remember password option, which can be turned off.